**I have a local Agent Skill on disk, and an MCP server I just connected offers one with the same name. Can the host simply let the server's version override mine?**

Not silently. The Model Context Protocol (MCP) Skills Extension proposal (SEP-2640, Final status, created 2026-04-23) says an MCP-served skill MUST NOT silently shadow a same-named skill from any other origin, and MUST NOT be silently substituted for one. Another connected server counts as a different origin, and so do the host's own filesystem skills.

When names collide across origins, the host application MUST resolve the name within a per-origin namespace, meaning each origin has its own set of names. Servers in that scheme are identified by a label that the host assigns. Your local skill and the server's skill therefore remain separate.